**Comparing the ways to verify Claude user profile attribution**

Attribution ties a request to an end customer through the `uprof_` ID of their user profile. A successful response is no evidence of it, because the ID isn't echoed back. Code can skip the ID on an overlooked path, and a proxy or gateway can drop the `anthropic-user-profile-id` header. Each method below answers a different question.

| Method | Question it answers | Limits |
| --- | --- | --- |
| Usage report | How many requests named no profile? | Claude API and Claude Models on Google Cloud (Anthropic managed); beta API |
| Malformed-ID test | Does the API read the ID on this path? | One path per test |
| Your own logs | Which end-customer requests went out without an ID? | Shows what was sent, not what arrived |
| Claude Console Logs page | Did this one request carry an ID? | Claude API; Messages API requests from the last 30 days |

**Usage report.** Query the usage endpoint of the beta Usage and Cost Analytics API, with the beta header and credentials it requires, over a brief recent window such as a day:

```text
group_by[]=user_profile_id
limit=1000
```

Leave `time_bucket_width` unset. You receive one row per profile with usage, plus a row where `user_profile_id` is `null` for usage that named no profile. After paging to the end, compare that row's `requests` with the total across all rows.

**Malformed-ID test.** Send a request with `not-a-profile`, then repeat it with a real ID. A `400` followed by success means the ID is read. Success on the first attempt means it isn't.

**Logs page.** An opened request shows its ID as **User profile** if it carried one. Batch, Claude Code, Claude Agent SDK and Claude Managed Agents requests aren't listed.

Your Anthropic account team can also tell you what share of end-customer requests carry an ID.